**Four days after rollout, nobody sees the button**

A help desk lead deployed Claude to her consulting team from the store on Monday. By Friday the tickets all say the same thing: there is no Claude button in Outlook.

For Claude for Outlook, the add-in that brings Claude into Outlook, the threshold is 72 hours. If the add-in has not appeared for people 72 hours after a store deployment, the admin should deploy it from the manifest file instead, uploading that file directly.

She downloads it from https://pivot.claude.ai/manifest-outlook.xml. In the Microsoft 365 Admin Center she goes to Settings, then Integrated apps, selects Upload custom apps, then Office Add-in, and uploads the file. She assigns people, selects Finish deployment, and grants Microsoft Graph admin consent. This route can also take up to 72 hours, and people may need to restart Outlook.